# Questions and answers: tracing and doubting records in claude-for-manufacturing

The consolidated dataset contract of the claude-for-manufacturing plugin puts a set of common columns on every row of the file that `data-consolidate` produces. Several of them say where a record came from and how far it can be trusted.

**What happens to a stoppage that ends before it starts?**
The `integrity_flags` column, which lists failed integrity checks, holds `end_before_start`. That flag and `duration_mismatch` have the same effect: the row still counts as an event, its minutes are held out of every minutes total and the minutes ranking, and the exclusion is stated with the row.

**Can a report state data freshness from a timestamp in the future?**
It cannot. With `future_timestamp` set, the originating system's `as_of` (its recording time) is untrusted, and no age or "data as of" is drawn from it.

**What if an NCR's part or date looks wrong?**
Under `ncr_part_differs` or `ncr_dated_before_wo`, both values are shown. The NCR's part label or date is not used for same-part history or to date a defect.

**How is a contradicted record reported?**
When `contradicted_by` names a record showing that missing activity happened, the row is an exception described as "one-sided, contradicted by" that record. It is never reported as "Checked, nothing wrong".

**Do rows from a newly added system carry the same columns?**
They do. The `custom-connector` skill must give every mapped row the common columns, including `source_system` and `source_ref`. It must also map keys to the pair, placing the new system's own identifier in the verbatim column while the normalization ladder supplies the normalized form.

**Can a connector add a column of its own?**
Only through a version bump of the schema. A field with no home otherwise stays out.